When a long, complex job runs asynchronously and comes back unfinished, the missing piece in the prompt may be an instruction to finish. A developer who sees this with Claude Fable 5.1 should tell the model not to close its turn before the work is complete. Detailed instructions on methodology are largely unnecessary, because Claude Fable 5.1 sustains very long tasks without much of that guidance, particularly if it has been given a clear goal.